Claude-powered artifacts are backed by real code that Claude writes in the Claude app. Anthropic's July 25, 2025 article says this code orchestrates complex AI functionality. The creator is not shut out of it: they can see the code, modify it, and share it freely. A Claude-powered artifact is an artifact that interacts with Claude through an API, making it an AI-powered app.